To get translated code compiling, the Claude Code Migration Kit gives exactly one process, the daemon that owns the build, the right to run it. Fixer agents work in parallel with no access to the compiler, taking errors from a machine queue cut up by module in leaves-to-root order, and rounds continue until nothing fails to compile. The scripted compiler pass over the whole codebase that produces this queue is the survey build, and `prompts/05-survey-build.md` is the prompt for this stage, Step 4.